Three patterns for pairing Zoom event notifications with Zoom API calls appear in the partner-built Zoom plugin for Claude. One runs from the REST API to webhooks, a second runs from webhooks back to the REST API, and a third runs from the Users API to webhooks. The plugin's webhooks subscriptions reference, kept in Anthropic's `knowledge-work-plugins` repository, describes joining webhooks with the REST API as common practice and calls these combinations skill chains.